Contract analysis, risk assessment and compliance checking could each be assigned to a separate agent, with every agent carrying its own specialized Skills for domain expertise. A system need not begin that way: one agent with legal skills might do the job at first, and the split into multiple agents could come later as complexity increases. This hypothetical contract review system is an example given in Anthropic's guide "Building Effective AI Agents."